**Stitching research together by hand**

An agricultural cooperative's analyst tool answers narrow questions, but a person still chains the steps: gather findings on crop markets, cross-check them, then assemble a planning spreadsheet. The developer wants one agent to carry the job from start to finish, even if it works for hours.

When the highest available capability is needed, the suggested starting model is Claude Fable 5.2, with model ID `claude-fable-5-2`. It is Anthropic's most capable model open to all customers, built for demanding reasoning and long-horizon agentic work, meaning agent tasks that extend over many steps.

Example uses for Claude Fable 5.2 line up with the cooperative's goal: agent sessions that run for hours, multistep deep research, and analysis carried through to a finished document, spreadsheet, or deck. The developer starts testing with `claude-fable-5-2` on a real planning question.